# Questions and Answers: Paths and Portability in Claude Code Plugin Commands

The answers here come from the examples in the command-development skill, which belongs to the plugin-dev plugin in the anthropics/claude-plugins-official repository.

**How does a plugin command load one of its own files?**

It combines the `@` file-reference syntax with `${CLAUDE_PLUGIN_ROOT}`, the environment variable that supplies a portable path to the plugin. A configuration file is loaded with `@${CLAUDE_PLUGIN_ROOT}/config/config-name.json`. A template for generating output is brought in with `@${CLAUDE_PLUGIN_ROOT}/templates/template-name.md`.

**Why not write out the full path?**

A hardcoded reference such as `@/home/user/.claude/plugins/my-plugin/config.json` breaks on different installations, according to the skill's examples. They give `@${CLAUDE_PLUGIN_ROOT}/config.json` as the correct form and say that it works everywhere.

**Where should a command be tested?**

The skill recommends testing with the plugin installed and also across different working directories:

```bash
cd /path/to/plugin
claude /command-name args

cd /tmp && claude /command-name
cd /other/project && claude /command-name
```

**How many of the common mistakes involve paths?**

Two of the four that the skill lists do: using relative paths instead of `${CLAUDE_PLUGIN_ROOT}`, and hardcoding plugin paths. The remaining two concern other matters. One is forgetting to allow required tools, which a command declares in the `allowed-tools` field of its YAML frontmatter. The other is not validating inputs, meaning the arguments that the command receives.